The Tineo plugin for Claude includes these flight tools: flight_booking_link, flight_quickadd, flight_quickadd_lookup, flight_route_lookup, flight_status_for_segment, get_flight_airport_conditions and get_flight_change_history. Tineo is a travel-planning service that lets Claude search flights and check flight status. Changes made through the plugin update the Tineo itinerary and do not book, cancel or change reservations with travel providers.